**`IBOAttendee` and `IBOAssistant` in the Zoom Windows Meeting SDK**

`IBOAttendee` and `IBOAssistant` are the interfaces of two breakout room roles that both involve joining rooms. The Attendee role (`IBOAttendee`) joins the breakout room it has been assigned and can request help from the admin. The Assistant role (`IBOAssistant`) can join any breakout room without an assignment. The partner-built Zoom plugin's guide in Anthropic's knowledge-work-plugins repository describes Assistant as a minor role.